`/local-report` and `/social-report` are the two report commands in the Windsor.ai for Local Business plugin for Claude, and each covers the last 30 days. `/local-report` is a location report with Google Business Profile views on Search and Maps, calls, direction requests, website clicks, top search keywords, new reviews and unanswered reviews per location. `/social-report` is an organic social report across Instagram, Facebook Pages, LinkedIn Pages, Threads, TikTok and YouTube, with the best posts per platform.